**Loading, keeping, and clearing: three ways information moves around a Claude conversation**

Information can enter a conversation when a task calls for it, outlast the conversation, or be removed to make room. In autumn 2025, Claude Platform released a beta feature for each of these movements.

**Loading.** Agent Skills launched on October 16, 2025 as the `skills-2025-10-02` beta. Each Skill was a folder that organized instructions, scripts, and resources for a specialized task, and Claude loaded it dynamically. Skills depended on the code execution tool, which had to be enabled.

**Keeping.** The memory tool, released in beta on September 29, 2025, enabled Claude to store information and consult it across conversations. Its scope was therefore wider than a single exchange. As of February 17, 2026, the memory tool no longer required a beta header.

**Clearing.** Context editing shared the September 29 release date and was also a beta. It provided strategies for managing a conversation's context automatically, and it grew in two steps:

1. The initial release cleared older tool results and tool calls as the conversation approached token limits.
2. On October 28, 2025, thinking block clearing was added under the identifier `clear_thinking_20251015`, extending automatic management to thinking blocks.

Consider a Claude assistant that helps a translator with a long manuscript over several weeks. A Skill suits the publisher's style instructions and checking scripts, because they are a packaged method for a specialized job. The memory tool suits the terminology decisions made on Monday that must still be available in Thursday's new conversation. Context editing suits the dictionary lookups that pile up as tool results during one long session and push it toward the token limit.